A translation workbench runs mostly on Claude Sonnet 5.6, but one step in each session is answered by a model from another provider. The developer worries that mixing in a foreign turn will invalidate Claude's earlier reasoning and considers restarting the conversation each time.

A restart isn't needed. Sonnet 5.6 has preserved thinking, which ties each thinking block (the reasoning your code sends back) to what came before it: `system`, `tools`, and every earlier message. The working rule is to only add to a conversation.

So place the other provider's turn at the end of the history, expressed as `text` and `tool_use` content. Nothing ahead of Claude's existing thinking blocks changes, and they stay valid. On the next Claude request, send the whole conversation, with Claude's own assistant turns exactly as the API returned them.